**I want to switch off a recurring Managed Agents job. We might need it again next quarter, or we might not. Which call should I make?**

Pause it. Claude Managed Agents scheduled deployments (beta) give you two ways to stop a schedule, and pause is the one you can reverse with an unpause later. Archive is terminal: the schedule ends, and the deployment can no longer be modified. Since you might want the job back, archiving would close a door you need open. Both calls in the Python SDK:

```python
client.beta.deployments.pause(deployment.id)    # reversible
client.beta.deployments.archive(deployment.id)  # permanent
```

Save archive for the day you're sure that the deployment is finished.